Customer service issues vary in complexity, so a workflow might classify each issue first and only then decide what handles it: a simple resolution agent or a complex multi-agent research team. In this example from Anthropic's Building Effective AI Agents guide, the process stays linear, while an intermediate result determines the type of agent that gets invoked. The guide's name for this hybrid architecture, which pairs a step-by-step process with a choice among agents, is "sequential workflows with dynamic routing."